**Shouldn't a tool call always return the finished work? My delegation tool holds until the helper completes.**

*I've written plenty of tools for earlier agents and they all worked that way. This one is for a Claude Fable 5.1 coding agent.*

The tool that starts a subagent is a case where you should return immediately. If it holds until the subagent finishes, the lead agent (the one delegating) is forced to stop, and it can't get on with anything else. Let the call come back as soon as the subagent is started. The finished work reaches the lead afterwards, in a later `user` message once it is ready, and a separate tool lets the lead wait for a result. Claude Fable 5.1 still often waits, even with this design.